**Ending a remote video subscription cleanly in Zoom's C++/CLI wrapper**

To stop a remote video subscription properly, the wrapper needs to hand back the same delegate it subscribed with and free the native handler it created. A review in the Zoom plugin's Windows Video SDK guide (Anthropic's knowledge-work-plugins repository) found ZoomVideoSDK.Wrapper failing on both counts and rated each medium severity. Keeping the handler, so that `UnsubscribeFromUserVideo` can delete it, is the recommended cure for the leak:

```cpp
m_remoteHandlers[userId] = remoteHandler;  // Store for later cleanup
```

The two flagged items are the `RemoteVideoHandler` memory leak and the call `unSubscribe(nullptr)`.